Adaptive thinking and effort are two model parameters for tuning an agent on the Claude API, on models that support them. Adaptive thinking lets Claude control when it thinks and how much. Effort adjusts the trade-off between thoroughness and token efficiency. Their shapes in a request are:

```
thinking: {type: "adaptive"}
output_config: {effort: ...}
```

Values for effort include `medium` and `max`.